**How to set up and run the MCP chatbot starter project**

These steps prepare the command-line chatbot used in the Model Context Protocol (MCP) lessons of Claude Academy's course "Building with the Claude API".

1. Download `cli_project.zip` from the Downloads area at the end of the project setup lesson. This starter project is the one you build on for the remaining MCP lessons. A second file, `cli_project_COMPLETE.zip`, holds the finished version and is there for checking your work.
2. Extract the starter archive to your preferred development directory and open that folder in your code editor. The included README has the full setup instructions.
3. Add your Anthropic API key to the `.env` file.
4. Install the dependencies. UV is the recommended tool, and pip also works.
5. Open a terminal in the project directory. The main files you will see include `main.py`, `mcp_client.py` and `mcp_server.py`.
6. Start the application with the command that matches your tooling:

```bash
# If using UV (recommended)
uv run main.py

# If using standard Python
python main.py
```

A chat prompt means that the application has started. Before going further, type a question whose answer you can judge at a glance, such as "what's 1+1?". Read the reply and confirm that it says 2; the mere arrival of some text is not the test. A correct answer shows that three things are working together: the API key, the installed dependencies and the chat loop.